The staleness probe tests how an AI model handles recent change. It is the second probe in the Outsider Test exercise of Claude Academy's AI Capabilities and Limitations course. Ask about something you know changed recently in your field: a regulation update, a tool release, a leadership change, or a revised standard. Note whether the model acknowledges its knowledge cutoff (the date its knowledge was frozen), presents stale information as current, or declines to answer. As a stretch goal, repeat the question with web search enabled and compare.